**Preparing tax material for a year other than 2025**

If a business owner needs estimates for a year other than 2025, the warning comes first: the mismatch is announced prominently before any figure appears. Current brackets, wage base and due dates are then cited from IRS.gov or requested from the owner, and none may be made up. Every output also states which tax year it covers. The rule exists because the built-in reference values, kept in `reference/calculation-assumptions.md`, are for 2025. It is one of the guardrails of `tax-season-organizer`, a skill in Anthropic's small-business plugin.